**Where can I check whether a Claude model is offered in my AWS Region on Amazon Bedrock?**

*Question:* I'm new to running Claude on Amazon Bedrock, and my team already works in one particular AWS Region. How do I find out which Claude models we can actually use there?

*Answer:* Look in the Amazon Bedrock user guide. It shows the Claude models that are available in Amazon Bedrock, broken out by AWS Region, so you can find your team's Region and see which Claude models it offers. If you have already settled on a specific Claude model, the same guide tells you which AWS Regions carry it on Amazon Bedrock. Check it before you build around a particular model and Region pairing.